Ready to file a bug report, a developer at a coworking-space booking service stares at a response whose list of records has nothing in it. She had set the start date years back and expected some history of security sign-offs.

An empty `data` array is a valid answer from the Claude Platform Compliance API Activity Feed when it is filtered to Security posture activities (`org_security_control_attestation_updated`). The feed contains only the changes made after it began recording these activities for the organization. Until someone makes or changes an attestation (a recorded statement about a security control), there is nothing to return.

Three steps test the setup. First, she verifies that the organization has Security posture activities. Next, a colleague attests to a control. Finally, she lets some time pass and repeats the same request to `GET /v1/compliance/activities`.